Images built for a forward proxy in a Claude Enterprise MCP tunnel deployment are tied to the release they were built on. If that release differs from the one being verified with cosign, the engineer must build the images again on the verified release. The rule applies only to deployments where images were built for a forward proxy.